**Q:** Export formats for Design and Slides in Claude Desktop on third-party (3P)? I need PowerPoint or Google Slides.

**A:** Open the design or deck and click **Export**. The formats differ by type:

- **Decks** export to PowerPoint, PDF, and HTML. In version 6.28899.2 or later, you can also export a slide as PNG.
- **Designs** export to HTML, PDF, and PNG. **Entire project (.zip)** exports a design's pages, files, and uploads.

PowerPoint therefore works for a deck, but you can't export a design to PowerPoint. Sending to Google Slides isn't available for either designs or decks.